Inline agents and predefined agents are two kinds of agent in the Claude Managed Agents multiagent configuration that the Anthropic Terraform provider exposes through its `anthropic_beta_agent` data source. Inline agents are defined when an agent spawns session threads, or in a workflow run's plan, and they are not saved. Predefined agents are saved agents, each resolved to a specific version. The matching read-only attributes are `inline_agents` and `predefined_agents`.